Every Monday, Fiona downloads all the settings for her agency's brand-voice Plugin and deletes the company-wide row by hand, because her manager only wants to see what individual teams have. Her marketing agency is a Claude Enterprise organization.

The Plugins API can filter for her. List Plugin Installation Settings takes an optional `target_type` query parameter that limits results to one kind of target, meaning whose setting it is. The value `organization` returns the organization-wide setting, and `rbac_group` returns the settings of RBAC (role-based access control) Groups.

```bash
curl "https://api.anthropic.com/v1/organizations/plugins/$PLUGIN_ID/installation_settings?target_type=rbac_group" \
    -H 'anthropic-version: 2026-10-21' \
    -H "Authorization: Bearer $ANTHROPIC_API_KEY"
```

Without `target_type`, the list holds both kinds of setting.